**A teammate told me the interleaved thinking header has stopped working on Claude Sonnet 4.6. True?**

Not quite: it is deprecated on that model, but it works. On Claude Sonnet 4.6 (`claude-sonnet-4-6`), sending the `interleaved-thinking-2025-05-14` beta header with manual extended thinking (`thinking: {"type": "enabled", "budget_tokens": 10000}`, for example) still gives you interleaved thinking, in which Claude thinks between tool calls.

There's also a route without the header. Claude Sonnet 4.6 supports adaptive thinking in the Claude API, and with `thinking: {"type": "adaptive"}` interleaving is automatic. Thinking is off by default on this model, so you must set the `thinking` parameter either way. In adaptive mode, the `effort` parameter in `output_config` controls depth in place of a token budget.